A birdwatching club's app turns members' sighting logs into an annual report. Its developer currently chops each log into pieces and feeds them in as chat text, which loses the column layout.

With Claude Managed Agents (beta, header `managed-agents-2026-04-01`), the logs can stay whole. To give an agent files for reading and processing, the developer uploads the files and mounts them in the sandbox where the agent works. The order is upload first, then mount.

Finished work travels the other way. The agent writes output files to `/mnt/session/outputs/` inside the sandbox, and the developer lists them through the Files API with the session ID as `scope_id`, then downloads them by ID. A file can take a few seconds to appear after the session goes idle, so a missing report calls for listing again after a short delay.